Update Agent (`POST /v1/agents/{agent_id}`) in the Claude Managed Agents beta treats five body parameters as full replacements: `tools`, `mcp_servers`, `skills`, `multiagent` and `execution_identity`. Whatever value the request sends for one of them takes the place of the stored value entirely, with no merging. The `metadata` parameter works differently, as a patch in which individual keys are upserted or deleted. Omitting any of these six parameters preserves what the agent already has.